`tool_use_id` links the two results of one slow call in async tools on the Claude Messages API. The first `tool_result` has `"status": "running"`. The second reuses the same id and delivers the outcome. On success, it holds the output in `content` and has no `status` field. On error, it has `"status": "failed"`, and its content names the work, the error type and the error message. Naming the work again, such as the package under test, can help Claude tell calls apart.

```python
error = future.exception()  # future: the call's finished background work
if error is None:
    result = {"type": "tool_result", "tool_use_id": tool_use_id, "content": future.result()}
else:
    result = {"type": "tool_result", "tool_use_id": tool_use_id,
              "content": f"{package}: {type(error).__name__}: {error}", "status": "failed"}
```